`date` is the required query parameter of Get Artifact Activity (`GET /v1/organizations/analytics/artifacts`), a beta analytics endpoint of the Claude API. It is a string naming the day for which artifact activity is reported. The value is interpreted as a UTC date, must be written in YYYY-MM-DD format, and can be no earlier than 2026-01-01.

```bash
curl -G https://api.anthropic.com/v1/organizations/analytics/artifacts \
    -H "Authorization: Bearer $ANTHROPIC_API_KEY" \
    -d 'date=2026-09-01'
```